The Klue connector for Claude includes five deal tools, each beginning with the prefix `deals_`. Its listing in the Claude marketplace names them as follows:

```
deals_find-opportunities
deals_get-buyer-requirements
deals_get-competitors
deals_get-recent-deal-tips
deals_get-deal-tip
```

One is a find tool, for opportunities. The other four are get tools, named for buyer requirements, competitors, recent deal tips and a single deal tip.